Finding a particular file in a customer-held Enterprise Frontier Safeguards (EFS) bucket on Amazon S3 starts with knowing its kind, because retained data, transcripts and review files share one bucket. Look for a case in `review-cases/`, a response in `review-responses/`, a summary in `review-summaries/` and a notice in `review-notices/`. A transcript is written to `transcripts/`. Retained data goes to folders at the top of the bucket such as `slab/`, `media/` and `slab-manifest/`, and the permissions and rules covering it extend to the `safeguards-data/` prefix as well.